To save some typing, a developer on a fitness app's workout-plan service proposes letting everything in the `inference` namespace call the Claude API. The namespace also holds a metrics exporter and a teammate's experiments, each under its own Kubernetes service account.

In Workload Identity Federation (WIF), a federation rule's `subject_prefix` is matched against the `sub` claim of the pod's projected token, and it should be as specific as the workload allows. A trailing `*` turns it into a prefix match:

```json
"subject_prefix": "system:serviceaccount:inference:*"
```

That looser form is right only if every service account in the namespace should map to the same Anthropic service account. Here the exporter and the experiments should not, so the rule names the one account in full:

```json
"subject_prefix": "system:serviceaccount:inference:inference-worker"
```

Going wider still, `system:serviceaccount:*` matches every service account in the cluster, so any pod could obtain a federated Anthropic token.